# Worked example: one day in an organization with ZDR for Claude Code

An organization has a qualified Claude for Enterprise account, and Anthropic has enabled Zero Data Retention (ZDR) for Claude Code on it. The following activities show which data ZDR reaches.

**A developer refactors a module in Claude Code, signed in to this organization.** The prompts and model responses are processed in real time. After each response is returned, Anthropic stores neither, unless that is needed to comply with law or combat misuse.

**The developer then asks a question in chat on claude.ai.** ZDR does not apply. The same holds for chat in Claude Desktop or the Claude mobile apps, and standard data retention policies govern the conversation.

**A colleague builds a Claude Sheets artifact in a Cowork session.** Neither the session nor the artifact is covered. Artifacts from chat and Cowork, including Claude Docs and Claude Sheets, remain until deleted unless the organization has set a retention period. Inside Claude Code with ZDR, artifacts are not available at all.

**An administrator opens the analytics dashboard.** The dashboard is one of the administrative capabilities available with ZDR on Claude for Enterprise, along with per-user cost controls, server-managed settings, and audit logs. It displays usage metrics and no contribution metrics, which ZDR organizations do not receive. Claude Code Analytics is not covered by ZDR: productivity metadata such as account emails and usage statistics is collected, while prompts and responses are not stored.